**Q: Sonnet 4.6 vanished from my model menu in Claude chat, but surely it's still in the phone app or in Cowork? I'm on Max.**

No, those were covered too. On the Free, Pro, Max, and Ultra plans, Anthropic took Claude Sonnet 4.6 out of the model selector, the menu where you choose a model, in both chat and Claude Cowork. The removal included Claude Desktop and Claude Mobile, so opening a different app on your Max plan won't bring the option back. Sonnet 4.6 stopped being selectable there as of December 8, 2026. Anthropic recommends Claude Sonnet 5.5 in its place. Team and Enterprise plans were not part of this change.